**Q: A coworker told me Scribe MCP has tools built around activity, including one with "create" in the name, and isn't only about documents. Is she right?**

She is. Scribe MCP, the Claude marketplace listing that connects Claude to Scribe, includes three tools with "activity" in their names:

- `search_my_activity`
- `read_activity_steps`
- `create_scribe_from_activity`

The one she remembers is `create_scribe_from_activity`, the only tool among the 11 listed whose name begins with "create". These three sit in the same tool list as document tools such as `search_documents` and `read_document`, and team tools such as `list_teams`. The listing describes Scribe's data as a structured record of how a team's work actually gets done, "built from real work rather than documentation."